**Deid: a plugin that swaps personal information for placeholders**

Deid is a plugin listed in the Claude plugin marketplace at claude.com/marketplace/plugins/deid. According to its listing, it gives Claude the text of a document in which names and other personal information have been replaced by placeholders, which are stand-in tokens that take the place of the original details. Both ends of the exchange happen on the user's own computer. The substitution is made there before Claude receives the text, and when Claude's answer comes back, the original information is put back into that answer on the same machine. The plugin has one stated prerequisite: the Deid application, running on a Mac.

The developer is roselabs. In the marketplace, each listing can show a developer tier, and Deid's tier is Verified. Anthropic explains the label in these words: "Verified plugins come from developers whose identity Anthropic has verified." The definition is a statement about who the developer is, and in this case it means that Anthropic has confirmed the identity of roselabs.

Two components come with the plugin, and their names differ only in capitalization. The first, written Deid with a capital D, is marked "Runs on your computer." The second, written deid in lowercase, is described as the means to "Work on a document that holds personal information through the Deid application."